Four questions are suggested to a non-lawyer who brings a proposed reply to a demand, charge or complaint to an attorney. Is this the right theory? Are defenses being preserved? Should an outside firm take over? What needs redaction or a privilege log? They form the last item of the attorney brief supplied by the internal-investigation skill, which belongs to the employment-legal plugin in Anthropic's claude-for-legal repository.